**Reference card: languages, platforms and models for the SDK tool runner**

*Purpose.* The tool runner is a helper in Anthropic's SDKs that takes over the agentic loop, meaning the repeated cycle of Claude requesting a tool, the application running it, and the result going back to Claude. It executes tools, handles requests and responses, manages conversation state, wraps errors, and provides type safety and validation. Use a manual loop instead if you need human-in-the-loop approval, custom logging or conditional execution.

*SDK languages.* Seven SDKs include it: Python, TypeScript, C#, Go, Java, PHP and Ruby.

*Platforms.* The status is beta everywhere it is offered.

| Platform | Status |
|---|---|
| Claude API | beta |
| Amazon Bedrock | beta |
| Amazon Bedrock (bedrock-runtime) | beta |
| Claude Platform on AWS | beta |
| Claude Models on Google Cloud (Anthropic managed) | beta |
| Claude Models on Google Cloud (Google managed) | beta |
| Microsoft Foundry | beta |

*Models.* Twenty model IDs are supported, in five families.

| Family | Supported IDs |
|---|---|
| Opus | `claude-opus-5-6`, `claude-opus-5-5`, `claude-opus-5`, `claude-opus-4-8`, `claude-opus-4-7`, `claude-opus-4-6`, `claude-opus-4-5-20251101` |
| Sonnet | `claude-sonnet-5-6`, `claude-sonnet-5-5`, `claude-sonnet-5`, `claude-sonnet-4-6` |
| Haiku | `claude-haiku-5-5`, `claude-haiku-4-5-20251001` |
| Fable | `claude-fable-5-2`, `claude-fable-5-1`, `claude-fable-5` |
| Mythos | `claude-mythos-5-2`, `claude-mythos-5-1`, `claude-mythos-5`, `claude-mythos-preview` |

Two of the IDs end in a date: `claude-opus-4-5-20251101` and `claude-haiku-4-5-20251001`. Copy them in full.